Jeff Rubin's first Claude-based practice exam for his class at Syracuse University had 20 multiple-choice questions, and he described its results as bad. Using it barely moved scores, "maybe a point above average." Rubin took the problem to experts at Syracuse's School of Education, who told him that multiple choice wasn't testing recall and that students were just clicking through answers without really engaging with the material.